One way to see what packaged design instructions actually change is to ask Claude for the same output in two states. A user might request a quarterly performance dashboard and ask to view the initial functional version as well as the elevated one, then compare them. The same instructions also apply to work that already exists, which Claude can evaluate and recreate with the integrated techniques. Both uses rely on a design Skill added to Claude.